While testing his school-timetable server, Finn got a checksum failure when he loaded its instructions in Claude Code. He corrected the value in his code, saved the file, and wondered whether to retype the command or start over from scratch.

For skills served to Claude Code through the MCP Skills extension, a fix or an edit calls for two steps in order. First, Finn restarts his MCP server. Then, at the Claude Code prompt, he enters `/mcp`, selects the server, which he added under the name **docs**, and selects **Reconnect**.

The same routine follows any edit, whether he corrects a `digest`, adjusts frontmatter, or rewrites a paragraph of `SKILL.md`. After reconnecting, he enters `/docs:<skill>` with his skill's name to load it again. A check that still fails names the size, checksum (`digest`), or header (frontmatter).